**From `write:claude_tag` to running hooks and MCP servers**

`write:claude_tag` is the only scope that an Enterprise Admin API key needs to add a plugin to a Claude Tag Bundle, which gives Claude tools in its attached Slack channels and workspaces. The addition has a direct effect: the plugin's hooks and MCP servers run in the sessions that use the Bundle. The scopes `read:claude_tag` and `read:plugins` serve other jobs, namely reading a Bundle's plugins and finding your organization's plugin IDs. All of this applies to the beta Claude Tag API, limited to Claude Enterprise organizations.